The Claude Cookbook recipe "Extracting structured JSON using Claude and tool use" (April 3, 2024) begins with a short Python setup. It installs three packages, imports `json`, `requests`, the `Anthropic` client class and `BeautifulSoup`, creates the Claude API client, and stores the model name `claude-haiku-5-5` in a constant that the examples reuse.

```python
%pip install anthropic requests beautifulsoup4

import json
import requests
from anthropic import Anthropic
from bs4 import BeautifulSoup

client = Anthropic()
MODEL_NAME = "claude-haiku-5-5"
```